`BetaDream` is what a successful (200) Cancel a Dream request returns on the Claude API. The object describes the dream, an asynchronous memory-store reorganization job, and has `type` set to `"dream"`. Its other fields are `id`, `archived_at`, `created_at`, `ended_at`, `error` (with `message` and `type`), `inputs`, `instructions`, `model` (with `id` and `speed`), `output_behavior`, `outputs`, `session_id`, `status` and `usage`. The Dreams API is in research preview, so this shape may change.